Setting the scope of a legal hold carries a cost in both directions: too broad means operational burden, and too narrow means spoliation risk. For that reason the claude-for-legal litigation-legal plugin treats scope as the user's judgment. A proposed scope is drawn from matter context and then waits for the user to confirm it, which is how the `legal-hold` skill handles the decision.